A sales operations developer is writing tests for a service that approves Claude's customer database searches, and he needs a realistic sample of what such a search looks like on arrival.

His service is an AI security server for Inference hooks, a Claude Enterprise-only feature. Anthropic sends it a tool call frame listing Claude's tool calls and receives allow or deny. A tool on an MCP server appears as a `tool_use` block like this:

```json
{
  "type": "tool_use",
  "id": "toolu_01GhIjKlMnOpQrStUvWxYzAb",
  "tool_name": "crm_search",
  "input": {
    "query": "accounts renewing in Q4"
  },
  "tool_info": {
    "type": "third_party",
    "toolset_name": "crm",
    "origin": "https://mcp.crm.example.com",
    "verified_origin": true
  }
}
```

The name is in `tool_name` and the arguments are in `input`. The `tool_info` object says who provides the tool, and `verified_origin: true` means Anthropic connects to that server itself. His tests should include blocks without `origin` too, since only some third-party tools have it.